An inventory tool that should enumerate files on Claude Platform on AWS, but not fetch their content, can be limited to `GET /v1/files`, which IAM authorizes through `ListFiles`. Letting it read one file's metadata at `GET /v1/files/{id}` changes that, because the action involved also covers `GET /v1/files/{id}/content`. That action is `GetFile`. Creating a file with `POST /v1/files` takes `CreateFile`, and removal with `DELETE /v1/files/{id}` takes `DeleteFile`. CloudTrail logs these `aws-external-anthropic` actions as Data events.